**Q: I've been burned by AI text that sounded right and had nothing behind it. I heard Claude Cowork points back to the actual documents it drew on. Is that true?**

That matches what Anthropic says. Claude Cowork is a version of Claude that reads and writes files on your computer and uses your connected work apps. According to Anthropic's Claude Cowork product guide, it produces polished output with citations back to the real files and messages. The guide contrasts this with the problem you describe, which it calls "plausible-sounding text assembled from nothing." It presents the result as "Polished output you can trust," and it ties that trust to the citations pointing at real material.